**Q: We pinned a Fable model in Claude Code, and its row in the `/model` picker says "Custom Fable model" with a long ID. My teammates find it confusing. Is that text fixed?**

It isn't fixed; those are the defaults for a Fable model pinned with `ANTHROPIC_DEFAULT_FABLE_MODEL`. Two variables change them.

For the row's display name, set `ANTHROPIC_DEFAULT_FABLE_MODEL_NAME`. Left unset, the row shows the model's name when Claude Code recognizes the pinned ID, and the pinned ID when it doesn't. For the description, set `ANTHROPIC_DEFAULT_FABLE_MODEL_DESCRIPTION`. Left unset, the row shows a default description that begins `Custom Fable model`.

```json
{
  "env": {
    "ANTHROPIC_DEFAULT_FABLE_MODEL_NAME": "Fable (team)",
    "ANTHROPIC_DEFAULT_FABLE_MODEL_DESCRIPTION": "Pinned Fable model for our team"
  }
}
```